Kwame runs release engineering for a team that works in GitHub. He would like flagging and releasing to happen automatically instead of depending on each developer's memory. He also wants a way to get an answer when the automation leaves a pull request unclassified.

The Release Autopilot skill in the LaunchDarkly plugin for Claude addresses both needs. According to the plugin's listing in the Claude plugin marketplace, the skill turns on GitHub auto-flagging and auto-releasing, and it explains why a pull request wasn't classified. The listing presents it under CodeControl, the part of the plugin that deals with feature flags and rollouts. Kwame installs the plugin, signs in to LaunchDarkly when prompted, and asks Claude to turn on auto-flagging and auto-releasing. If a pull request later goes unclassified, he can ask Claude for the reason through the same skill.